# Design note: composing with `next(e)` in Claude Code mods

A Claude Code mod draws through a JavaScript `ui.render` hook with the signature `($, e, next)`. What the hook does with `next` decides whether its drawing sits alongside existing output or displaces it.

**The reference.** At render sites that Claude Code draws itself, such as `Spinner`, calling `next(e)` yields `{ type: 'engine', ref }`, a reference to Claude Code's drawing. The exception arises when a mod running after yours returned a tree of its own, in which case you don't get that reference. A hook may return the reference unchanged or nest it in a `Box`:

```javascript
on('ui.render', { component: 'Spinner' }, async ($, e, next) => {
  const { Box, Text } = $.ui.resolve(e)
  const theirs = await next(e)
  return Box({ flexDirection: 'column', children: [theirs, Text({ children: ['under the spinner'] })] })
})
```

Here the spinner still animates, and `under the spinner` shows beneath it.

**Skipping `next`.** Returning a tree without calling `next` replaces the drawing. On the `Spinner` site, a hook that returns `Text({ children: ['Claude has made ' + calls + ' tool calls'] })`, where `calls` is the mod's own counter, shows that sentence in the spinner's place while Claude works.

**The question dialog.** Replacement isn't available for `AskUserQuestion`, the dialog Claude uses to question the user. A mod can add to it only with a tree holding the reference exactly once and its own elements placed above. Claude Code falls back to its own dialog otherwise.

**The band on older releases.** Before v2.1.323, mods shared a single drawing in the `AbovePrompt` band over the prompt, and one mod's tree replaced what later mods drew. A mod that also supports those versions puts `await next(e)`'s result among the children of a `Box` that stays valid. On v2.1.323 or later, that child doesn't draw the rows of other mods.